**Questions from someone who received a Claude invite link**

*What happens when I click the link?*
An invite link lets you join a Claude Team or Enterprise organization directly. If you aren't logged in, Claude prompts you to sign up or log in. It then compares your email domain with the organization's allowed domains, and a match lets you proceed.

*Does an admin have to approve me?*
Usually not. People who come in through the link are added automatically once their domain is verified, even if the organization has a new member approval setting. There are two exceptions. On some plans, a university email address such as .edu or .ac.uk follows the approval setting, so admin approval may come first. And when the organization has reached its seat limit, every request made through the link waits for an admin.

*Which seat do I get?*
You are placed in the lowest seat tier that is available.

*What if I joined earlier and click the link again?*
Existing members are sent to the chat interface automatically.

*I use the same email address for a personal Claude account. Do I lose it?*
You have two options: keep both accounts or close the personal one. The exception is when your organization has claimed your account, in which case keeping both isn't available.